Every language a support desk covers typically brings a separate model or an extensive translation process when tickets are classified with traditional machine learning. An organization serving a global customer base can avoid both and streamline its support by using a classifier that handles tickets in various languages without that per-language setup. In ticket routing built on Claude, this comes from Claude's multilingual capabilities.